A request for a Confidential Information Memorandum (CIM) may arrive with no company named. In that case, Anthropic's Investment Banking plugin directs Claude to ask the user for the target company and for the available source materials. When the request does include a company name, the direction is simply to use that name. Both branches are written into the plugin's `/cim` command, found in the GitHub repository anthropics/financial-services.